Claude's Excel Skill (`xlsx`), which generates workbooks from a prompt, comes with two design recommendations in the Claude Cookbook notebook "Claude Skills for financial applications" (October 15, 2025, model `claude-sonnet-5-5`). First, each sheet should focus on one specific purpose, for example P&L (Profit & Loss), metrics or charts. Second, complexity should be added incrementally, beginning with a simple workbook that is enhanced afterwards.